**A refused edit to Claude's tool access**

Not every request to alter the tools Claude can use in Slack goes through. A script might try to change the GitHub repositories or loaded plugins in a Claude Tag Bundle (a named set of tool access) and be turned down by the Claude Tag API, the beta for Claude Enterprise organizations. Automation should allow for that outcome. The explanation for why a change was accepted or refused lies in the Bundle rules and limits.